Bird counts from a weekend survey are saved on a conservation group's laptop as `data.csv`. Their Go program starts an agent to summarize them, but mentioning a local path gives the agent nothing to open.

A Managed Agents session refers to a file by the ID that an upload returns, so the file goes to Claude Platform first. With the Go SDK, open it, defer the close, and pass the handle as `File` to the beta method `client.Beta.Files.Upload`:

```go
csvFile, err := os.Open("data.csv")
if err != nil {
    panic(err)
}
defer csvFile.Close()

file, err := client.Beta.Files.Upload(ctx, anthropic.BetaFileUploadParams{
    File: csvFile,
})
if err != nil {
    panic(err)
}
fmt.Printf("File ID: %s\n", file.ID)
```

The value to keep is `file.ID`. It becomes the `FileID` of an `anthropic.BetaManagedAgentsFileResourceParams`, the file resource that mounts the survey into the session when `client.Beta.Sessions.New` is called.